The phase-name check validates a printed dynamic workflow in Claude Managed Agents (beta). An agent prints its workflow, the plan for a run, from its own context, so the phase names in the printout are compared with those in the same run's `workflow_run.created` event. That event cuts names to 64 characters, so a longer name in the printout matches if the event holds its first 64. A real mismatch means the workflow has not been obtained. The reader then says so and works from the run's events and threads.